Context from repositories and connected tools is what informs the agents in Factory, according to the product's listing on the Claude Marketplace. Those agents are not tied to a single interface. An engineer can find them operating in a terminal or an IDE, on the web, on the desktop, and in CI/CD, the automated pipelines for integrating and shipping code. These Claude-powered agents are named Droids, and Factory is the autonomous software engineering platform they belong to.